**Why a custom tool's policy can survive deletion on Amazon Bedrock**

Deleting a custom tool's permission setting from a Terraform configuration leaves its current value in place on Amazon Bedrock, though a later edit or move of the list entry can reset it. Elsewhere, the same deletion returns the setting to its default of `always_allow`. The Anthropic Terraform provider documents this difference for `tools.custom.permission_policy` on `anthropic_beta_bedrock_agent`, its resource for a Managed Agents agent on Amazon Bedrock.